**Two ways to send a command to the background in Claude Code**

When you want a command in Claude Code to run without holding up the conversation, you have two options. You can say so in your prompt, for example by asking Claude Code to start the development server in the background. Alternatively, for a regular Bash tool invocation, a keyboard shortcut moves it to the background: press `Ctrl+B`. If you work in tmux, one press isn't enough. Its prefix key means tmux users must press `Ctrl+B` two times.